A technical writer at a recipe-planning startup is preparing an onboarding note about the Claude-based assistant in their product. His draft says that people taught the model by writing out the single correct answer to every question, and an engineer flags the line as wrong.

The technique he needs to describe is reinforcement learning from human feedback (RLHF), which was used in training Claude. In RLHF, the human contribution is a ranking: people look at a set of two or more example texts and put them in order. A reinforcement learning process then pushes the model toward outputs that resemble the texts placed higher. A corrected sentence for the note would read: "People ranked sets of at least two sample texts, and training encouraged the model to favor responses similar to the better-ranked ones."